**Q: We already have a popular `create_note` tool on our MCP server. Can I just bolt an attachment parameter onto it for Claude users?**

Put the file argument on a new tool instead. A file argument is a tool argument marked with `x-mcp-file` that takes a user's file, and it depends on the experimental File Uploads and Downloads extension (`io.modelcontextprotocol/files`). A client without that extension can't reliably fill such an argument, so adding one to a tool that people use today can break that tool.

Leave `create_note` as it is, and define a separate tool for the upload, in the style of a `save_to_folder` tool that takes a folder ID and a file. Claude sends files only to connectors added from the Connectors Directory.